During a town hall held on Zoom, a moderator sees spam appear in the chat and wants a button in her team's dashboard that removes a single post while the event is running. The Zoom Meetings API has an operation for deleting a live webinar message, with the operation ID `deleteWebinarChatMessageById`. The endpoint reference in the partner-built Zoom plugin, part of Anthropic's knowledge-work-plugins repository, gives the call as:

```
DELETE https://api.zoom.us/v2/live_webinars/{webinarId}/chat/messages/{messageId}
```

The dashboard needs two values: the `webinarId` of the event and the `messageId` of the chat message. Whoever builds the button should use the `/live_webinars/` prefix, which differs from the `/webinars/` and `/past_webinars/` prefixes of other webinar endpoints. The exact scopes should be checked on the Zoom API Hub operation page before implementation.